**Avoiding doubled projects when the web app import ran first**

A project can exist both in a Claude Desktop export zip file and on the new computer if you already ran the Claude for Government Web import there. After **Import as my own**, a dialog shows the overlapping projects and takes a single answer for all of them. Differing files or instructions from the zip file aren't lost: they're saved inside the project's folder, under `From the imported file`. To end up with one copy of each project, click **Merge into existing**.